`ant auth print-credentials --profile admin --access-token` prints the OAuth access token for an `ant` CLI profile named `admin` that has logged in with the `org:admin` scope. Capturing its output in `ANTHROPIC_AUTH_TOKEN` makes the token available for calls to Anthropic's Admin API, which manages the organization. Tokens from an interactive login are short-lived; when a request comes back with a 401, run the same export again.

```bash
export ANTHROPIC_AUTH_TOKEN=$(ant auth print-credentials --profile admin --access-token)
```